Overnight, an agent that updates a bakery chain's online menus failed partway through. In the morning, the automation engineer wants to see what was on screen at each moment and what the model chose to do.

The trajectory viewer in Anthropic's computer use reference implementation is built for this. It starts with:

```
streamlit run viewer/app.py
```

The viewer loads a recorded trajectory, the record of an agent's run, and lets him step through the agent's turns with screenshots, thinking, tool calls, and usage per step. Anthropic's May 13, 2026 guide to computer and browser use with Claude says it is best for answering "what did the model actually see, and what did it decide?" after a failed run. It is an optional debugging aid and isn't required for a working integration.